**Q: Our spare server runs Windows, and half the team hasn't updated Claude Code in a while. Can we still stand up the Claude apps gateway?**

Both points need fixing first. Windows isn't supported as a server platform for the Claude apps gateway, the self-hosted service that is included in the `claude` binary. The gateway server runs only on the native Linux binary. macOS works for local development.

On versions, Claude Code v2.1.195 or later is required in two places: the machine running the gateway server and each developer's machine. Updating the server alone isn't enough. To get the latest release, run:

```bash
claude update
```

If your database is PostgreSQL 11, 12 or 13, the gateway server needs the newer v2.1.290 or later.